A contributor added his plugin out of alphabetical order in a marketplace, and CI printed a notice but still passed. The repository owner wants to know why, and how to make such notices block a merge.

Two inputs of the `validate-plugins` action in anthropics/claude-plugins-community govern this. The action's policy rules are called invariants and carry codes such as I1, the alphabetical sorting rule. The `warn-invariants` input lists the codes treated as WARN instead of ERROR, and it defaults to `"I1 I3 I5 I8"`. That default is why the sorting problem only warned.

The second input, `fail-on-warnings`, defaults to `false`. Turning it on treats warnings in steps 11, 20 and 40 as failures, which are the invariants, the marketplace schema check and the in-repo folder check:

```yaml
        with:
          fail-on-warnings: "true"
```